**The agent fetched a PDF and now won't follow a link inside it. It also ignores URLs from our MCP server. Bug?**

Both behaviors are expected. In Claude Managed Agents (beta), `web_fetch` opens only URLs that appeared earlier in the session, and just three kinds of tool result qualify. One is the address of a web search result. Another is the text of a page `web_fetch` already returned, provided the page isn't a PDF and the full URL is shown. The third is the result of a custom tool that Claude called directly, unless it's marked `is_error: true`. MCP tool results don't qualify, nor does output from `bash` and the other sandbox tools, nor anything in Claude's own output. To get such a link opened, send it in a user message.